To let Claude Code run the Airtable server locally over the Model Context Protocol (MCP), you supply its API key as an environment variable, a server name, and the command that launches it:

```bash
claude mcp add --env AIRTABLE_API_KEY=YOUR_KEY --transport stdio airtable \
  -- npx -y airtable-mcp-server
```

Here `airtable` is the name and `npx -y airtable-mcp-server` is what gets run. Any other stdio server, meaning one that runs as a local process, follows the same general pattern: `claude mcp add [options] <name> -- <command> [args...]`.